How big is Mercado Libre's Claude Cowork deployment overall?

A quote in Anthropic's Mercado Libre case study puts it at 31,000 employees. The full line reads: "Claude Cowork now reaches 31,000 employees—one of the largest enterprise deployments globally." That description of its relative size is the quoted claim in the case study. Separately, the same case study reports more than 26,500 people reached across marketing, HR, legal, compliance, and the business and commercial teams.